While testing against Amazon Bedrock, Kwame notices that fetching a single saved note returns its text, but listing notes or updating one returns the record without it. He suspects a bug in his client code.

That difference is the default behavior of the Claude API's beta memory endpoints on Amazon Bedrock, where a memory is a text document at a path inside a memory store. The optional `view` query parameter, of type `BetaManagedAgentsMemoryView`, controls whether a `memory` or `memory_version` in the response includes its `content`. It defaults to `full` on retrieve operations and to `basic` on list, create and update operations. Under `basic`, a memory's `content` is `null`.

Kwame adds `view=full` to the query string wherever he needs the text. On list operations, `full` limits each page to at most 20 items.